**Extract, then classify, then summarize, always in that order**

Imagine support tickets that must pass through extraction, classification and summary in a fixed order, with an engineer able to look at what extraction returned. Current Claude models (Claude 4.6 and later among them) do most multistep reasoning on their own, using adaptive thinking and subagent orchestration, in which Claude hands work to specialized subagents. This job, however, calls for visible intermediate results and a set pipeline shape. Sending each stage as its own Claude API call, one after another, meets both needs. The technique is called explicit prompt chaining.